The **Encryption keys** section in the Claude Console can stay missing even after **Organization** is selected from the dropdown menu at the top of the Data retention page. Two causes explain that. One is that the user's role doesn't include the section. The other is that customer-managed encryption keys (CMEK) aren't turned on for the organization.